**Same request, different outcome in Java and Ruby**

A non-streaming Claude request for 32,000 output tokens goes ahead from Java and runs until its timeout, while Ruby stops it with `ArgumentError`. The difference lies in the SDKs, since the API imposes no streaming requirement of this kind. C#, PHP and the CLI behave like Java for the models listed in Claude models. Python (`ValueError`), TypeScript (`AnthropicError`), Go and Rust (an error each) behave like Ruby. What they check is whether `max_tokens`, or `MaxTokens` in Go, is over 21,333.